`allowMobileSimulatorToolsOutsideSandbox` is a managed setting for Claude Code in Claude Desktop. Set to the JSON boolean `true`, it keeps Claude's iOS Simulator tools on where an organization requires the sandbox in managed settings. Administrators set it wherever they require the sandbox. The key needs Claude Desktop v5.1231.0 or later.

```json
{ "allowMobileSimulatorToolsOutsideSandbox": true }
```